A session that refuses to archive can still be found later, because the road trip planner quickstart keeps the planner agent's entry in `claude-lock.json` until then; listing by that ID is how a later run locates the session. More generally, a lockfile entry remains only for as long as archiving its Claude Managed Agents resource continues to fail. This is what makes it safe to run `./agents/teardown.sh` again.